Calls to `/v1/environments`, `/v1/sessions`, or `/v1/agents` carry the same compliance limit no matter where the agent's tools execute. Pointing a session at a self-hosted environment (beta), where your own worker process runs each tool call, leaves that limit in place, just as using Anthropic's cloud sandboxes does. The limit in question is HIPAA: Claude Managed Agents is not eligible for it, and no sub-feature of the product is exempt.